**`claude mcp login <name>` after a stored-credentials error**

`claude mcp login <name>` is a shell command that signs you in to an MCP server interactively, and running `/mcp` in a Claude Code session is the alternative. Use one of them when you retry after `Couldn't read the stored credentials for MCP server` and the server then reports that it needs authentication. That report means Claude Code found no sign-in it can use for the server.

```bash
claude mcp login <name>
```